Browser use (`browser_toolset_20260801`), the Claude API tool for driving a browser that your application runs, supports these models:

- Claude Opus 4.8 and later Opus versions
- Claude Sonnet 5 and later Sonnet versions
- Claude Haiku 5.5
- Claude Fable models
- Claude Mythos models

One product limit applies regardless of model: the tool isn't available in Managed Agents.